# Pairing session: designing an event-creation tool for Claude

Two developers are writing a tool for the beta tool runner in the Anthropic Python SDK, the feature that executes the tool-calling loop for them.

```python
import json

from anthropic import beta_tool


@beta_tool
def create_calendar_event(
    title: str,
    start: str,
    end: str,
    attendees: list[str] | None = None,
    recurrence: dict | None = None,
) -> str:
    """Create a calendar event with attendees and optional recurrence.

    Args:
        title: Event title.
        start: Start time in ISO 8601 format.
        end: End time in ISO 8601 format.
        attendees: Email addresses to invite.
        recurrence: Dict with 'frequency' (daily, weekly, monthly) and 'count'.
    """
    if attendees and len(attendees) > 10:
        raise ValueError("Too many attendees (max 10)")
    return json.dumps({"event_id": "evt_123", "status": "created", "title": title})
```

**Ines:** Where did the `input_schema` go?

**Tomas:** The decorator derives it from the signature, which keeps schema and code in one spot. `title`, `start` and `end` are the required inputs. `attendees` and `recurrence` are optional, so they default to `None`.

**Ines:** But `start: str` says nothing about the format.

**Tomas:** That detail sits in the docstring. `Args:` specifies ISO 8601 for the times and names the `frequency` and `count` keys of `recurrence`.

**Ines:** The `raise` worries me. In our manual loop we caught exceptions and marked the result with `is_error`, the flag that tells Claude a call failed.

**Tomas:** Raising is how a `@beta_tool` function reports failure. The runner does the wrapping, so we never touch the flag.

**Ines:** And why bother with a descriptive message?

**Tomas:** Claude reads it. In the manual-loop version on `claude-opus-5-6`, a request to invite 15 people to an all-hands hits this same error. The expected answer states the cap of 10 and proposes either two sessions or having the user pick the 10 who matter most.